**How to study prompt quality on Claude Academy**

Two neighboring modules of "Building with the Claude API", a Claude Academy course, deal with prompts: one on evaluating them and one on writing them. This procedure follows the course order.

1. Open the "Prompt evaluation" module and take its introductory lesson of the same name.
2. Continue with "A typical eval workflow". An eval is an evaluation.
3. Work through "Generating test datasets" and "Running the eval".
4. Take both grading lessons, "Model based grading" first and "Code based grading" second.
5. Set aside 5 minutes for the "Quiz on prompt evaluation", which closes the module. It is labeled quiz 2 of 8.
6. Move to the next module, "Prompt engineering techniques", which opens with the lesson "Prompt engineering".
7. Study the four techniques in turn: "Being clear and direct", "Being specific", "Structure with XML tags" and "Providing examples".
8. Finish with the "Quiz on prompt engineering techniques".

These two quizzes are part of a course total of eight. The others cover accessing Claude with the API, tool use with Claude, features of Claude, Model Context Protocol, and agents and workflows, and the Final Assessment is the eighth. After the Final Assessment, the course lists a completion badge.